What happens when a theater's lighting rental agent asks to release a crate of fixtures at 3 a.m., or when the pop-up that asks the shop lead crashes? The developer's draft lets the request through.

Make refusal the default. In a Python client for a Claude Managed Agents session created with async tools (`async_tools={"type": "enabled"}`), calls whose `evaluated_permission` is `ask` go to `approve(call)`, a function you write. It should deny when nobody is attending, and an exception inside it becomes `"deny"`. A custom tool call with a permission value the client doesn't recognize stops the client with a `RuntimeError` and never runs.

```python
try:
    result = "allow" if approve(call) else "deny"
except Exception:
    result = "deny"

# in the event handler, for agent.custom_tool_use
if event.evaluated_permission not in ("ask", "allow", "deny"):
    raise RuntimeError(f"Not running {event.id}: its permission is {event.evaluated_permission}")
```

Send `result` in a `user.tool_confirmation` event. A call that arrives marked `deny` isn't run either.